A beekeeping app's developer searches for a setting to place the agent's saved files in `/data/notes`, and drafts a prompt paragraph telling the agent where to look. Neither is needed in a Claude Managed Agents self-hosted environment. When `EnvironmentWorker`, the SDK worker, claims a session with memory stores attached, it downloads each store to a directory under `/mnt/memory/` derived from the store's name. A store named "User Preferences" lands at `/mnt/memory/user-preferences/`. No field exists for choosing a different path, and the location is the same one a cloud session would use. The session's system prompt already describes the path to the agent. The developer's part is to make `/mnt/memory` exist and be writable, leave the per-store directory for the worker to create, and run the Python, TypeScript or Go SDK worker, as the `ant` CLI worker does not mount stores.